Asking the Compliance API for an Artifact's content as a ZIP archive takes one addition to the query string: the value `zip`, assigned to `multi_file_format`. No other value exists for it, and the Download Code Artifact Content endpoint defines no other query parameter. The parameter is an optional string, so a request can leave it out, but Claude Docs and Claude Sheets require it.

```bash
curl "https://api.anthropic.com/v1/compliance/apps/code/artifacts/$ARTIFACT_ID/content?multi_file_format=zip" \
    -H 'anthropic-version: 2026-10-21' \
    -H "Authorization: Bearer $ANTHROPIC_COMPLIANCE_API_KEY"
```